# Design note: relocating a Helper script for Claude Code on macOS and Linux

**Context.** The team manages Claude Code in the terminal from the Enterprise Admin Console and routes requests through a gateway. The **Helper script** set on the console's **Connection** page currently sits in each developer's home folder and begins with this line:

```bash
#!/usr/bin/env bash
```

**Problem.** Claude Code checks the script before running it. On macOS and Linux it proceeds only when the developer's account can't change the script, the interpreter named on the `#!` line, any file named by an argument, or any folder above those files. A folder that the developer can write to fails that test. The first line also needs the interpreter's full path in place of `#!/usr/bin/env`.

**Cost of failing.** With a failed check, Claude Code in the terminal stops short of the organization's gateway or base URL. It turns to the provider and credentials set on the computer, and it doesn't start if no provider is set. In a setup with a cloud provider and no base URL, the developer would need personal credentials.

**Decision.** Move the script to `/opt/corp/bin/corp-cred-helper`. Make the script, its interpreter, its argument files and all parent folders owned by root with mode `755`. Change the first line:

```bash
#!/bin/bash
```

**Constraints.** Root may own the files, but Claude Code itself must not run as root, because the script doesn't run in that case. The same macOS and Linux rules cover the **OTLP headers helper script**.

**Known gap.** Passing the checks says nothing about programs the script launches or about code the interpreter loads from the developer's folders. Claude Code inspects neither.